Amal wants an alert whenever old Claude Code files stay on a developer's machine longer than they should. Her first rule fires on any nonzero failure count and treats zero as all clear.

The attribute to watch is `files_past_cutoff` on the `claude_code.retention_sweep` OpenTelemetry event (Claude Code v2.1.227 or later). It counts files older than the `cleanupPeriodDays` period that the sweep couldn't delete, for instance because of a permission error or a file held open.

Her rule has two weak spots. First, the count also includes every stale folder found under `skills/synced/` or `plugins/synced/`, whether or not the sweep moved it to the trash; apart from those folders, a value above zero does mean files outlived the period. Second, zero proves nothing. A failed removal of a whole directory goes to `error_count`, the number of errors hit while listing or deleting files, so Amal should monitor both.